Sizing the output limit for a city-council meeting research bot, a developer reasons that a recap runs about a page and allows just enough tokens for that. The estimate forgets thinking.

On a request for on-demand compaction, the Claude API beta (header `compact-2026-09-04`) that returns a summary instead of a reply, `max_tokens` caps the entire call. Thinking that happens before the summary is counted against it, and a call that hits the limit returns no summary. The value should leave room for a long one. Anthropic's example with `claude-opus-5-6` sets `max_tokens=16000`.

Claude Opus 5.6 writes long summaries, so 16,000 is the minimum to use on that model. At the `xhigh` or `max` effort level, the limit should be at least 64,000 and the response should be streamed.